Julian maintains an open-source library and will not let an unattended agent near his issue tracker until he knows exactly which operations it can call. The agent in the Sentry triage quickstart for Claude Managed Agents (`anthropics/claude-quickstarts`) has a short list. It uses `mcp_servers` plus a fail-closed `mcp_toolset` for its connection to Sentry's hosted MCP server, and four tools are enabled:

- `search_issues`
- `search_events`
- `get_sentry_resource`
- `analyze_issue_with_seer`

These match the agent's job: search Sentry and gather issue context, rank the last 24 hours of issues and, when Seer is available, ask it for root-cause analysis and remediation guidance. Julian can compare these four names against what he is willing to allow before he deploys the schedule.